# Which Claude Tag tracking prompt fits the situation?

Claude Tag, which brings Claude into Slack channels through `@Claude` mentions, returns a different kind of project-tracking result depending on the prompt. There are three: a status digest delivered once, a digest delivered on a daily schedule, and a follow-up that continues until an approval arrives.

## You need to know where things stand right now

Choose the one-time status update when status is scattered over days of channel scroll. Ask in the project channel:

```text
@Claude where are we on the migration? What's blocked and on whom?
```

The reply lands in the thread and reports what moved, what is blocked, and on whom. Claude assembles it from channel history plus any connected trackers.

## The team wants a regular summary

Choose the scheduled digest when the same status question comes up day after day. One message establishes it:

```text
@Claude every weekday at 5pm, post a project digest: what moved today, what's blocked, and what hasn't been touched in three days.
```

## One item is waiting on someone's sign-off

Choose the approval follow-up for a contract that sits with legal, a design review that has drawn no comments, or a pull request that waits on a reviewer. Claude follows the item until it closes, sends a nudge when the review stalls, and posts when the state changes. Code approvals need a code connection, such as GitHub, in the channel.

| Need | Result | Duration |
| :- | :- | :- |
| Current status | One-time digest | A single request |
| Regular summary | Scheduled digest | Repeats every weekday |
| A pending sign-off | Follow-up | Until the approval lands |